**Q: The roles in the EFS S3 template have `kms:Decrypt`. Can they use our other keys, or call KMS directly?**

Neither. In the Amazon S3 setup for Enterprise Frontier Safeguards (EFS) customer-owned storage, which is in beta, every KMS permission of the roles that give Anthropic access is limited to the one KMS key that the setup file creates for your bucket. In addition, `kms:GenerateDataKey` and `kms:Decrypt` carry the `kms:ViaService` condition for Amazon S3 in the bucket's region. A role can therefore encrypt and decrypt with that key only through Amazon S3, and can't do so by calling AWS KMS itself. The CloudFormation template or Terraform file shows these conditions in full.